Programmatic tool calling has a common core of fifteen models in the Messages API. They are Claude Fable 5.2, Fable 5.1, Fable 5, Opus 5.6, Opus 5.5, Opus 5, Opus 4.8, Opus 4.7, Opus 4.6, Opus 4.5, Sonnet 5.6, Sonnet 5.5, Sonnet 5, Sonnet 4.6, and Haiku 5.5. Each can call your tools from code in a code execution container on all four supported platforms: the Claude API, Claude Platform on AWS, Claude Models on Google Cloud (Anthropic managed), and Microsoft Foundry (hosted on Anthropic).